A dedicated tool is a tool defined for one particular action in an agent built on the Claude API, as opposed to running that action through a general bash tool. Promoting an action this way gives the harness, the developer's code that handles Claude's tool calls, an action-specific hook with typed arguments. The harness can then intercept the call, gate it, render it or audit it.